**Each month we send about 10 million input tokens to Claude Fable 5.1 and get 2 million back. What would that look like on Claude Fable 5.2, and what do we give up?**

At base prices, the same token counts cost 20% less. Claude Fable 5.1 charges $10 per million input tokens and $50 per million output tokens, so your month is $100 + $100 = $200. Claude Fable 5.2 charges $8 and $40, which gives $80 + $80 = $160.

The headline specifications stay the same. Both models have a 1M-token context window, 128K max output, always-on adaptive thinking (the model decides how much to think), a default effort of `high` on the Claude API, and a June 2026 reliable knowledge cutoff. Check the Fable 5.2 migration guide for what does change.